When the Keychain on macOS can't save a refreshed login, an app on release 0.3.329 or later of the Claude Agent SDK for TypeScript no longer sees a 401 or `authentication_failed`. Error handling that matches on those older values will miss this case. Since that release, the status field `api_error_status` holds `null`, and the `error` field holds `invalid_request`.